**Troubleshooting: reading odd lines in a RAG end-to-end evaluation log**

This entry covers the 100-question end-to-end evaluation in the Claude Cookbook guide on retrieval augmented generation (RAG), published July 2, 2024. Its recorded run used Claude 3 Haiku to generate answers and Claude 3.5 Sonnet to judge them.

**Symptom: an XML error appears in the middle of the run.**

```
ERROR:root:XML parsing error: mismatched tag: line 3, column 601
```

The judge's replies are tagged text. An outer `<content>` element wraps an `<explanation>` of how the Generated Answer compares with the reference Correct Answer, followed by `<is_correct>` holding `true` or `false`:

```xml
<content>
<explanation>The Generated Answer is correct. ...</explanation>
<is_correct>true</is_correct>
</content>
```

In the recorded run, the mismatched-tag message above was logged on one question and the evaluation did not stop. It reported "Processed 70/100 questions. Current Accuracy: 0.8000" and moved on to the questions that remained.

**Symptom: a plausible answer is graded `false`.**

Read the `<explanation>` element, which names the difference. One question asked what to do before running a classification evaluation with Claude. The reference gave two steps: develop test cases, and look at Anthropic's guide to developing test cases. Claude 3 Haiku got the first step right but offered "build a strong input prompt" as the second. Claude 3.5 Sonnet called these substantively different steps, noted that the pointer to the test case guide was absent, and set `<is_correct>` to `false`.